For a Zoom Rivet app that handles events, two things have to line up. Event names in the code must be exact matches, for instance `bot_notification` or `interactive_message_fields_editable`. Module-specific webhook endpoints must also agree with what the Marketplace subscription settings say. Both checks belong to the event and state handling step of the Rivet SDK 5-Minute Preflight Runbook, the `@zoom/rivet` checklist in the partner-built Zoom plugin of Anthropic's `anthropics/knowledge-work-plugins` repository.